The integrated terminal and the in-app file editor are two tools that the April 2026 redesign brought into the Claude Code desktop app. The terminal runs tests or builds alongside a session. The file editor opens files, lets the user make spot edits directly and saves the changes. Anthropic added them so that users can review, tweak and ship Claude's work without switching over to their own editor.